Two config files exist for the Claude Enterprise MCP tunnel client, one per install type: Docker Compose keeps it at `/etc/tunnel-client/config.yaml`, and Helm at `/etc/tunnel-client/config/tunnel-client-config.yaml`. You need the right one to find out why a tunnel client never connects, because the diagnostic command `doctor` takes it as `<path>`. With Docker Compose, use `docker compose exec tunnel-client /tunnel-client doctor --config <path>` from the deployment directory. With Helm, choose a pod that isn't Ready and use `kubectl -n mcp-tunnel exec <pod> -c tunnel-client -- /tunnel-client doctor --config <path>`.